Automatic caching of server tool results is a Claude API behavior with one precondition and one fixed lifetime. The precondition is that prompt caching is already enabled, meaning the request carries at least one `cache_control` marker. When Claude then uses a server tool, for example web search, web fetch or code execution, the API adds a cache breakpoint to the tool's result before the next iteration of the agentic loop runs. The lifetime, or TTL, of that added breakpoint is always the 5-minute default. TTLs that the developer chose for their own markers have no influence on it.